An operator who doesn't want the private key for signing agent tokens stored in a file has two alternatives to the `key_file` setting on a self-hosted Claude Managed Agents server. For AWS KMS or Google Cloud KMS, the agent identity setting to use is `kms_key`. For the secret manager that you run, the one to use is `key_secret`.